**Troubleshooting Claude Managed Agents: matching a symptom to the feature behind it**

Each entry below points from something observed in Claude Managed Agents to the feature that should be examined.

**Web search or web fetch does not reach the site you expected.** Check `allowed_domains` and `blocked_domains`, the fields that restrict these two tools. If they look right, keep going, because `allowed_hosts` and your organization's Console web settings also apply in a session.

**A domain list is rejected.** The `allowed_domains` and `blocked_domains` fields have rules, and validation errors are part of the feature. Review the values against those rules.

**A tool's permission handling is surprising.** Find out which policy type is in effect: `always_allow`, `always_ask` or `auto`. Config is per tool, so look at the specific tool involved. An `auto` policy has three outcomes, which means a single result should not be assumed. In the events, inspect the fields `evaluated_permission` and `evaluation`.

**A session seems to have stopped.** Look at its status before doing anything else. Sessions go through status transitions, idle and terminated each have their own semantics, and resuming is governed by rules.

**An MCP server is configured but its credentials seem absent.** The MCP connector has two halves. Declaring the server happens on the agent, and credentials arrive by injection from a vault (the store for credentials) at the session. Confirm that both halves were set up.